Priyanka has started contributing to discussions about Model Context Protocol (MCP) tool results. She wants her proposal moved up the queue, disagrees with a design choice, and hopes to become an official member. She is unsure whom to ask for each.

The MCP Core Primitives Working Group (WG) divides these decisions by type. The WG Leads act autonomously on meeting logistics and scheduling and on proposal prioritization within the group. They also triage and close in-scope SEPs, the protocol's proposals, autonomously, but must document their rationale. Technical design within scope is not the leads' call alone: it is decided by WG consensus. New WG Members are approved through WG Member sponsors.

So Priyanka asks the leads about the queue, argues her design point with the whole group, and seeks sponsorship from existing WG Members to join.